**The `provider_config` parameter of Update External Key**

`provider_config` is the body parameter of the Claude API's Update External Key endpoint that holds the KMS (key management service) provider identity and auth coordinates of a CMEK external key config. It is optional and can be an `AWSExternalKeyConfig`, a `GCPExternalKeyConfig`, an `AzureExternalKeyConfigParam`, or null. Once any workspace references the config, `provider_config` cannot be changed. For a Google Cloud key, the provider and `key_name` are unchangeable even before that point.